On a shared workstation at a robotics firm, some engineers connect through Claude Desktop SSH sessions while others run `claude` in a terminal. Owen, the team lead, wonders whether he must label the machine twice, and where the label will show up in his telemetry backend.

One setting covers both groups. When `OTEL_RESOURCE_ATTRIBUTES` in the `env` block of the remote machine's managed settings file holds a value such as `host.name=build-7`, Desktop SSH sessions and the Claude Code CLI on that machine both send it.

The `host.name` attribute arrives in the OTLP resource block. By default, it also appears on metric datapoints and on events. If Owen wants custom attributes in the resource block only, he sets `OTEL_METRICS_INCLUDE_RESOURCE_ATTRIBUTES=false`.